Budget forecasting, donor analysis, outcome tracking and survey synthesis differ in subject, but the same check applies before handing any of them to Claude or another AI. Run a trial on work you have already finished and confirm which parts the AI gets right. From there you either proceed with greater confidence or discover what should not be delegated. Claude Academy's Claude 101 course calls this general-purpose method of testing on past work the delegation diligence loop.